A housing clinic student has polished a repair demand letter, and the tenant is anxious for it to go out today. Since it isn't going to a court, he wonders if he can delete the banner at the top and mail it to the landlord. The output of the `/legal-clinic:draft` skill in Anthropic's claude-for-legal repository says no. It warns that filing a draft with a court or agency, or sending it to a client or opposing party, has legal consequences for the client.

For that reason a licensed supervising attorney reviews, edits and signs off before the document leaves the clinic. The banner is the AI-assisted draft header, and it is stripped only after that sign-off. The warning ends: "Do not send or file this draft without supervisor approval." He takes the letter to his supervisor first.